Two weeks after her recipe company's MCP server went live in Claude's catalog, Amara, who handles developer relations, is guessing at adoption from scattered customer emails. She also wants to know whether the server is running well.

Both answers are in the place where the server was submitted. Once an MCP server is published in the Claude Connectors Directory, the catalog of connectors for claude.ai, Claude Desktop, Claude Mobile, Claude Code, and Cowork, the developer portal dashboard at claude.ai/directory/manage shows that server's health and usage. The same dashboard handles submission before publication and monitoring after it. The usage view is relevant to Amara's work for another reason too: ranking in the directory is usage-based, similar to other app stores.